A network engineer at a manufacturer receives a ticket that says only "open the firewall for Claude." He has been adding hosts one at a time as users complain, and he wants an orderly way to prepare the change request for Claude Desktop on third-party (3P).

The hosts to allow for Claude Desktop on 3P fall into five groups, and he can structure the request around them:

- always required hosts
- inference provider hosts
- hosts for updates, telemetry, and services
- hosts for optional features
- hosts for updates inside the virtual machine

He works through the app's firewall rules group by group. These firewall allowances differ from the agent egress allowlist. If the company's devices connect through a proxy, he also needs to review the network proxy setup for Claude Desktop on 3P.